**Q: My stdio MCP server runs fine when I start it by hand, but `claude mcp get` in Claude Code shows a command that isn't what I typed. What went wrong?**

You most likely left out the `--` separator that goes before the server command in `claude mcp add`. Delete the entry with `claude mcp remove <name>`, then add the server again with `--` placed ahead of the command. If you wrote `.mcp.json` by hand, check its syntax and location.

One version detail affects this check. Before Claude Code v2.1.285, `claude mcp get` printed no `Command` line for a stdio entry saved without a `type` field, such as a hand-written `.mcp.json` entry. On those versions, use this command, which prints the command line either way:

```bash
claude mcp list
```